The cold-start-interview skill of Anthropic's legal-clinic plugin (claude-for-legal repository) tells Claude never to write a practice profile, the clinic's configuration, with silent gaps. Before writing, Claude reviews the interview and lists every question that was skipped or answered with a placeholder. Examples are ethical preconditions still open, practice areas without templates, supervision-flag triggers not set, and a handbook promised but not uploaded. It asks whether to fill these now or leave them as placeholders, then waits for the supervising attorney's reply.